**Worked example: testing a monthly close control with the sox-testing skill**

Suppose a tester wants to check a hypothetical monthly control using the sox-testing skill from the Finance & Accounting plugin in Anthropic's anthropics/knowledge-work-plugins repository:

```
/sox financial-close 2024
```

The skill's first four workflow steps then apply in order.

**Identify the controls.** The monthly control appears among the area's key controls.

**Determine the sample size.** Twelve monthly instances call for 2–4 samples based on risk. For comparison, an annual control (population 1) tests its 1 instance, quarterly (4) samples 2, weekly (52) samples 5–15 and daily (about 250) samples 20–40, those ranges also following risk. Per-transaction controls, with a varying population, sample 25–60 based on risk and volume.

**Generate the selection.** A monthly control is periodic, so systematic selection fits: items at fixed intervals from a random start point, representing all sub-periods. A transaction-level control would default to random selection, using random numbers and covering the full period.

**Create the workpaper.** It lists the control's ID, description, owner (left for the tester), type, frequency, key status, assertions and period. Next come the objective (whether the control operated effectively throughout the period), procedures, expected evidence, Pass/Fail results per sample, and exceptions with description, root cause, compensating control and impact.

The tester marks one conclusion before the "Tested by" and "Reviewed by" lines. No exceptions supports Effective; isolated exceptions support Effective with exceptions. A control that did not operate effectively is a Deficiency, a Significant Deficiency if more than inconsequential, and a Material Weakness if a material misstatement has a reasonable possibility of not being prevented or detected.

This is not audit or legal advice; qualified financial professionals should review the workpaper before use in audit documentation.